**Do I have to name my Skill when I create it?**

*Quick one: is `display_name` mandatory on Create Skill, and can I rely on it as a lookup key?*

It's optional, and no, don't use it as a key. On the Claude API's beta Create Skill endpoint (`POST /v1/skills`), `display_name` accepts a string or null and serves as a label for people to read. It must fit on a single line and can be up to 255 characters long.

Leave it out at creation and the API derives it from the `name` value in the frontmatter of your SKILL.md file. As a result, every Skill ends up with a `display_name`. The label is not unique, so two Skills may share one. The unique identifier is the Skill's `id`.